Strategic thinking that a law school clinic student needs to write down goes in the case's internal analysis file. That is the rule in Anthropic's legal-clinic plugin, which separates such material from the dated record of client calls, emails and letters. Privileged or attorney-only notes fall outside what that record is built to handle. The boundary is set by `/client-comms-log`, the skill in the claude-for-legal GitHub repository that keeps the communications log.